# Environment checklist for Claude Code agent teams

Agent teams, in which a lead Claude Code session coordinates teammate sessions, are experimental and disabled by default. Two parts of the environment are worth checking when they behave unexpectedly: the setting that switches them on or off, and the terminal tools needed for split panes.

## Which value of the variable applies

`CLAUDE_CODE_EXPERIMENTAL_AGENT_TEAMS` enables teams at `1` and disables them at `0`. A `settings.json` entry that turns them off looks like this:

```json
{ "env": { "CLAUDE_CODE_EXPERIMENTAL_AGENT_TEAMS": "0" } }
```

When several places set the variable, go through them in turn:

- **Shell export:** a `0` in user `settings.json` overrides it.
- **Project settings, local settings and a `--settings` payload:** these apply later than user settings, so a `1` in any of them beats the user's `0`.
- **Managed settings:** these apply last of all. When an organization enables agent teams here, ask the administrator to change the value.

An edit to a settings file needs no new session. Claude Code reapplies its `env` values when the file is saved and rereads the variable whenever Claude spawns a subagent.

## What split panes require

In split-pane mode each teammate has its own pane. If you explicitly requested it and no teammates appeared:

- On macOS, Linux or WSL, confirm that tmux is installed and reachable through PATH:

```bash
which tmux
```

- For iTerm2, make sure the `it2` CLI is installed and that iTerm2 preferences have the Python API enabled.

In in-process mode, look for teammates in the agent panel below the prompt input instead.